An IT admin at an architecture firm wants the software team to try Claude Code this month, but she does not want to open it to all eight departments at the same moment.

Access gating in Claude Enterprise handles this. It lets an admin determine the groups and custom roles that can use products like Claude Code and Claude Cowork, rather than relying on an all-at-once switch. She can allow the software team's group and leave the other departments without access for now.

Anthropic's August 2026 cost guide advises this kind of staged rollout: start with one team, watch the results, and expand department by department. The guide lists access gating as the first of Claude Enterprise's cost controls to work through, ahead of model controls and hard spend caps.